**Troubleshooting: new 400 errors from the Claude API after switching to `2026-10-21`**

*Symptom.* A request that succeeded with `anthropic-version: 2023-06-01` returns a 400 error once the header says `2026-10-21`.

*Where it can appear.* The Messages API changes in this version cover three kinds of call: `POST /v1/messages`, token counting, and every request inside a Message Batch that was created with `2026-10-21`. Check all three against the causes below.

*Cause 1: a document in Claude's turn.* Look for a `document` block sitting directly in a message whose role is `assistant`. That placement is now rejected, and the fix is to send the document in a `user` message. You can leave alone any document nested inside another block, such as a web fetch tool result that Claude returned.

*Cause 2: citations in the user's turn.* Search `user` messages for `text` blocks with a non-empty `citations` array, including the `text` blocks inside `search_result` blocks. Delete `citations` from them. Two similar-looking things stay valid: citations on `text` blocks in `assistant` messages, such as earlier replies from Claude that you send back, and the setting `"citations": {"enabled": true}` on documents and search results.

*Cause 3: a sampling parameter.* Sending `temperature`, `top_p`, or `top_k` in a Messages or Message Batch request produces a 400 error. Setting the parameter to its default value doesn't help, so remove all three. The latest major versions of the SDKs and the `ant` CLI have dropped them as well.

This request has none of the three problems:

```bash
curl https://api.anthropic.com/v1/messages \
  -H "x-api-key: $ANTHROPIC_API_KEY" \
  -H "anthropic-version: 2026-10-21" \
  -H "content-type: application/json" \
  -d '{
    "model": "claude-opus-5-6",
    "max_tokens": 1024,
    "messages": [{"role": "user", "content": "Hello, Claude"}]
  }'
```